A member who makes a file bigger than the size limit can avoid the Inference hooks file check (beta, Claude Enterprise) if oversized files are configured to pass, because no file frame goes to the AI security server for a verdict. That option is labeled **Allow with no check**. The default, **Block**, refuses an oversized covered file, with two exceptions: shadow mode, where a deny blocks nothing, and files outside the rollout percentage. Both choices belong to the **Files over the limit** setting.